**We're deciding between buffered and unbuffered tool input for a coding assistant built on the Claude API. What should tip the decision?**

Ask two things: do your tools take large parameters, and does latency matter? A coding assistant that passes whole blocks of code to a tool, with a user waiting on the result, fits fine-grained tool streaming well. That feature, enabled with `eager_input_streaming: true` on a user-defined tool in a streamed request, skips server-side buffering, so the first fragment of a big parameter such as a document or code block lands earlier than under standard buffered streaming.

The price is validation. The API no longer checks the JSON before streaming it, which makes your client responsible for coping with partial or invalid input.